**Connecting a plugin to an outside service**

An inventory analyst wants his Claude Code plugin to reach the company's stock database. He isn't sure what the connection file contains or how coworkers will learn to set it up.

Plugins integrate external services through MCP, the Model Context Protocol. Phase 5 of `/plugin-dev:create-plugin`, in the plugin-dev plugin, has Claude load the mcp-integration skill and create a `.mcp.json` configuration containing:

- the server type: stdio for a local server, SSE for a hosted one
- the command and args, using `${CLAUDE_PLUGIN_ROOT}`
- an extensionToLanguage mapping if it is an LSP
- environment variables as needed

A server that runs locally on his machine would therefore be stdio, and a hosted one would be SSE. For his coworkers, Claude documents the required environment variables in the README and provides setup instructions.